# Worked Example: QC Choices for a Mouse Brain Dataset

Suppose a researcher has droplet-based single-cell RNA-seq data from mouse brain and wants to study a rare cell population. The scverse QC guidelines of the single-cell-rna-qc skill, in Anthropic's bio-research plugin, lead to four choices.

**1. Gene name patterns.** The organism is Mus musculus, so mitochondrial genes are those matching lowercase `mt-*`. Ribosomal genes match `Rpl*` and `Rps*`, with only the first letter capitalized. Hemoglobin genes match `Hb*`, with `Hbp1` excluded.

**2. Mitochondrial threshold.** Mitochondrial percentage (MT%) is the share of a cell's counts that comes from mitochondrial genes, and the default hard threshold is 8%. The guidelines say brain and neuron samples may need a higher threshold of 10-15%, so the researcher considers a value in that range. A blood sample could have gone the other way, to a more stringent 5-8%. A tumor sample would often need more permissive thresholds, owing to biological variation.

**3. Gene cutoff.** Once cells are filtered, the standard recommendation is to drop genes detected in fewer than 20 cells, which balances noise reduction with information retention. That cutoff may lose very rare markers, and the guidelines suggest 10 cells for rare-population studies. With a cutoff of 10, a marker detected in 14 cells stays in the dataset, whereas a cutoff of 20 would have removed it.

**4. Doublets.** Because the data is droplet-based, doublet detection is always recommended. It identifies and removes multiplets, meaning two or more cells in one droplet. The skill's workflow does not include this step, so the researcher turns to one of the tools the guidelines name: scDblFinder, scrublet or DoubletFinder.